A deployment lead exports a fresh Claude Desktop configuration to roll out company-wide. A few warehouse laptops have not been updated in months, and she relies on locks that limit which plugin tools staff may use.

She should update those laptops first. Claude Desktop v1.40609.0 (2026-08-27) changed the Setup window's configuration exports and the published bootstrap JSON schema to write `orgPluginSettings` in its array form. Desktop versions before 1.15200.0 read only the older record form, and given the array they do not enforce plugin tool locks. The whole fleet must therefore be past 1.15200.0 before an exported configuration using the array is deployed.

The same release deprecated the record form, accepting it until October 7, 2026. Afterwards an invalid `orgPluginSettings` entry makes that tool policy unavailable until it is rewritten.